Alt-tab, type, alt-tab, scroll: a developer building a returns helper for an online shoe store edits the agent's settings in one window, chats from a second, and tails output in a third. By the time he spots something odd, he has forgotten which setting he changed.

For an agent on Claude Managed Agents, the Claude Console puts all of this on one page. After configuring the agent in the builder, he starts a test session with the inline session runner. From there he can send messages, such as a customer asking to swap a size 42 for a 43, and watch the session's event stream without leaving the page where the configuration sits.

The Console agent builder is in beta on every model. Managed Agents itself is a beta feature of the Claude API and Claude Platform on AWS.